**Code review question: `files=[open(".claude-plugin/plugin.json", "rb"), ...]` in a Python plugin upload. The path is right there in `open()`, so it's preserved?**

It isn't. When the Anthropic Python SDK's `client.organization.plugins.create` receives a bare file object, it sends that file under its base name only. The manifest arrives as `plugin.json`, and the Claude Enterprise Plugins API does not find it there. Ask the author to state each path in a `(filename, file)` tuple:

```python
import anthropic

client = anthropic.Anthropic()

with (
    open(".claude-plugin/plugin.json", "rb") as manifest,
    open("skills/account-research/SKILL.md", "rb") as skill_md,
):
    plugin = client.organization.plugins.create(
        files=[
            (".claude-plugin/plugin.json", manifest),
            ("skills/account-research/SKILL.md", skill_md),
        ],
    )
```

The alternative is to open one `.zip` or `.plugin` archive in `"rb"` mode and pass `files=[archive]`.